Development and production do not share credentials in a Zoom app: the values for one environment differ from those for the other. A developer does not have to create them by hand, because the build flow produces them on its own for both environments. The setup guide in the team-chat skill of the Zoom plugin, from Anthropic's knowledge-work-plugins repository, names these auto-generated credentials as the Client ID and Client Secret.